A 200 status after a request to delete an Artifact in Anthropic's Compliance API does not confirm that the content is already gone. It confirms two things: the deletion has been initiated, and the Artifact has been claimed. The removal of content then finishes asynchronously. This is how the Delete Code Artifact endpoint behaves, which is called with DELETE on `/v1/compliance/apps/code/artifacts/{artifact_id}` and irreversibly deletes a Code Artifact with all its versions.